**How big is the context after compaction?**

*Q: After the Claude API auto-compacts a conversation, how do I tell how large the remaining context is?*

Read the last entry in the response's `usage.iterations` array, which lists usage for each sampling iteration. With threshold compaction (the beta `compact_20260112` edit on the Messages API), the final iteration's token counts reflect the effective context size once older content has been replaced by the summary.

Suppose the array holds a `compaction` entry with 180,000 input and 3,500 output tokens, followed by a `message` entry with 23,000 input and 1,000 output tokens. The `message` entry is last, so its counts describe the context after compaction. Summing all the entries answers a different question, namely how many tokens the request consumed and was billed for.